The cold-start-interview skill of the litigation-legal plugin (GitHub repository anthropics/claude-for-legal) describes three ways of working litigation. In-house counsel own many matters at once, most of them run by outside firms, and status rollups and board memos are part of their job. Firm associates or paralegals go deep on one or a few matters, doing brief drafting, discovery, deposition prep and document review. Solo or small-firm lawyers intake, triage, advise and draft with no partner above them, and their economics are contingency or retainer.